A developer building a maths quiz app asks Claude for lists of numbers and then digs them out of the reply with a regular expression. His project already uses Valibot, so he can describe the shape he wants and let the Anthropic TypeScript SDK return parsed data. Valibot goes through the SDK's Standard Schema support, which is currently in the beta namespace. He first wraps the schema with `toStandardJsonSchema` from `@valibot/to-json-schema`, then hands it to `betaStandardSchemaOutputFormat`.

```ts
import { betaStandardSchemaOutputFormat } from '@anthropic-ai/sdk/helpers/beta/standard-schema';
import Anthropic from '@anthropic-ai/sdk';
import * as v from 'valibot';
import { toStandardJsonSchema } from '@valibot/to-json-schema';

const client = new Anthropic();

const NumbersResponse = toStandardJsonSchema(
  v.object({
    primes: v.array(v.number()),
  }),
);

const message = await client.beta.messages.parse({
  model: 'claude-sonnet-5-6',
  max_tokens: 1024,
  messages: [{ role: 'user', content: 'What are the first 3 prime numbers?' }],
  output_config: {
    format: betaStandardSchemaOutputFormat(NumbersResponse),
  },
});

console.log(message.parsed_output?.primes); // [2, 3, 5]
```

The call is `client.beta.messages.parse()`, and the array is read from `message.parsed_output?.primes`.